**I fixed my OAuth metadata, but Claude still uses the old values. Where's the cache purge for MCP tunnels in Claude Enterprise?**

There isn't one. For MCP tunnels in Claude Enterprise, Claude keeps a saved copy of your OAuth metadata, and you can't clear it. Your change applies only when Claude reads the metadata again, which happens at a sign-in, so the fix is to wait for that read.

One set of values is unaffected. The issuer and endpoints that you set in a Tunnel OAuth configuration, the claude.ai settings with fields such as **Authorization endpoint** and **Token endpoint**, don't depend on the saved copy. Only values that Claude takes from the metadata documents have to wait.